**Checking a telemetry destination while it is disabled**

There is no need to enable a telemetry destination just to see whether it accepts spans from the Claude API. A disabled destination can be tested as it stands, and the test leaves its `state` untouched. The request that does this is the Test a Telemetry Destination call, made with the disabled destination's ID in the path:

```
POST /v1/organizations/telemetry_destinations/{destination_id}/test
```